`BetaAnalyticsUsageOrderBy` is a type defined for the Claude API's beta organization analytics usage endpoint, GET `/v1/organizations/analytics/usage`, which reports token usage across a date range broken out by dimension. The type takes one of five string values:

```
"output_tokens"
"requests"
"time"
"total_tokens"
"uncached_input_tokens"
```

Three of the five end in `_tokens`, and the remaining two are `"requests"` and `"time"`.